Custom styles in the `docx` JavaScript library carry IDs chosen by the author. Paragraph styles are defined in `styles.paragraphStyles` and applied to a `Paragraph`, while character styles are defined in `styles.characterStyles` and applied to a `TextRun`. The docx-js.md tutorial in Anthropic's Resume Generator demo recommends them over inline formatting for consistency.

```javascript
// In styles.paragraphStyles
{ id: "myStyle", name: "My Style", basedOn: "Normal",
  run: { size: 28, bold: true, color: "000000" },
  paragraph: { spacing: { after: 120 }, alignment: AlignmentType.CENTER } }

// Applied
new Paragraph({ style: "myStyle", children: [new TextRun("Custom paragraph style")] })
```